**I scrolled up in `ant beta:sessions connect` and new output stopped arriving. Did it hang?**

Scrolling up explains it. In the terminal view that the `ant` CLI attaches to a Managed Agents session, PgUp and PgDn scroll, and scrolling up pauses following of the live session. Press End to resume.

If you were scrolling to work out what the agent was doing, Ctrl+O may help more. It toggles the detail display, which shows tool inputs and results, token usage and status events. To have that detail expanded from the moment you attach, pass `--verbose` or its short form `-v`:

```sh
ant beta:sessions connect sesn_011CZkZAtmR3yMPDzynEDxu7 -v
```